**Q: At onboarding we recorded a placeholder labor rate. My understanding is that quote-build in Claude for Manufacturing will still price jobs on it. Correct?**

Yes. In the quote-build skill of Anthropic's Claude for Manufacturing plugin, a placeholder counts as a rate when the plant recorded it at onboarding in the `## Plant context` block, marked as a placeholder and with its assumption. The skill calls running on a placeholder an expected state.

Conditions apply. Every line the placeholder touches, and the cost sheet as a whole, is labelled "placeholder rate — not confirmed". The placeholder goes on the assumptions list by name, and the gaps list names it but never gives its value. Any rate that the model supplies itself, from a benchmark or a lookup, is still refused.